The Common Room plugin's call-prep skill proposes an activity per attendee after a call, created with `commonroom_create_object`. A demo maps to `UserInputAttendedDemoAdded` and any other meeting to `UserInputAttendedMeetingAdded`. A next meeting booked maps to `UserInputBookedMeetingAdded`, product feedback to `UserInputProvidedProductFeedbackAdded`, and a feature request to `UserInputSubmittedFeatureRequestAdded`. The body is one or two sentences from the call's transcript, recording or notes, and `occurredAt` is the meeting time.